**Q: Why is my app handling the same Zoom webhook event several times, and what should I change first?**

Zoom retries webhook delivery after timeouts, and those retries can leave your integration processing the same event multiple times. The webhooks troubleshooting guide in the Zoom plugin for Claude, in Anthropic's knowledge-work-plugins repository, covers this under "Timeouts / Retries / Duplicate Events."

The first fix it lists is to respond fast: acknowledge the delivery as soon as possible, then enqueue the work. In practice, the handler replies to Zoom first, and the processing waits in a queue and runs afterward. The guide pairs this with a second fix, which is making handlers idempotent so that repeated deliveries are deduplicated.